**Q: Review season is coming up. Since smart reports in Claude Enterprise show output and spend, I figured I could use them to see who's pulling their weight. Fair use?**

No. Anthropic states that Claude Enterprise smart reports "aren't for evaluating individual performance or making employment decisions." The purpose it gives is different: the reports help an organization understand adoption and plan investment. Their structure is built around the team. You select a team, a date range, and the products to include, and Claude reads a sample of the team's transcripts and groups the work into workstreams, with spend, deliverables, and the most common points of friction.